**Where to manage Claude API access, usage, and billing**

A developer building with the Claude API will at some point need to handle billing, look at usage, or manage access to the API. These three tasks share one home, and its web address is platform.claude.com. The name of the product at that address is Claude Platform.